**Reading interactions, scorecards and content analysis for a conversation**

The endpoint for getting conversation interactions in Zoom Revenue Accelerator has an OAuth scope named after participants, not interactions: `zra:read:conversation_participants`. That pairing comes from `granular-scopes.md` in the Zoom plugin, part of Anthropic's knowledge-work-plugins repository. The same file ties fetching scorecards to `zra:read:conversation_scorecards` and fetching content analysis to `zra:read:conversation_analysis`. All three granular scopes are listed both plain and with `:admin` appended.